Having an `NPM_TOKEN` set in the environment does not make it acceptable to publish the Anthropic SDK for TypeScript from a personal machine. The contributing guide of anthropics/anthropic-sdk-typescript tells contributors not to do so. Manual releases are made by running the `Create releases` GitHub action, and that workflow is the only intended user of `bin/publish-npm`.